**What do the best-tuned production agents reach for cache reads? I want a stretch target.**

Aim for the mid-90s in percent. In Anthropic's aggregate of agent loops on the Claude API (14 days ending August 23, 2026), the unit was an organization-day, one organization's usage on one day. The top decile of coding organization-days read 95.9% or more of input tokens from the prompt cache. For support, research, data and other agents, the top decile started at 94.2% to 94.8%.

Reaching 80% is common in coding: about 72% of coding organization-days did so. A six-hour sample of coding requests with 25 or more prior tool calls split into 92% cache reads, 7% cache writes and under 1% uncached input.